**Q: I've avoided asking Claude Code to run slow shell commands because I believe it just kills anything that runs too long. Am I remembering that right?**

That behavior was replaced in Claude Code 2.0.19. With that release, Claude Code began to move long-running bash commands to the background automatically instead of killing them, so a slow command carries on running. Anthropic's changelog entry for the version says: "Auto-background long-running bash commands instead of killing them. Customize with BASH_DEFAULT_TIMEOUT_MS". The name to know if you want to adjust the behavior is therefore `BASH_DEFAULT_TIMEOUT_MS`.